**What an MCP App can do through its host**

An MCP App, an interactive HTML interface rendered in a conversation by a Model Context Protocol (MCP) host, can do four things over its connection to that host. It can request tool calls, send messages, update the model's context, and receive data from the host. The app remains isolated from the host throughout. Even so, it can call MCP tools, because those requests travel through a secure postMessage channel.